# Design note: who controls plugins at each level of Claude for Government

Control over plugins in Claude for Government is divided among the tenant, its organizations and their members. Administrators work on the **Plugins** card under **Settings > Config** in the admin portal.

**Tenant.** A plugin added at the tenant level flows to every organization. Each organization sees it on its own **Plugins** card under the heading **From levels above**.

**Organization.** An organization can add plugins as well. If it adds one whose name matches a tenant plugin, the organization's copy takes priority for that organization's members.

**Lock.** A tenant administrator who wants the list to be read-only for organizations can lock it. The control sits on the card under **Advanced: raw configuration**.

**Delivery to members.** Each plugin on the card carries an install behavior, changed by setting it on the plugin's row and saving. With **Auto-install**, the plugin lands on every member's Claude Desktop without any member action. With **Members choose**, it is only offered, and members install it themselves from their organization's plugins in Claude Desktop.

**Members' own plugins.** Whether members may add plugins beyond those is decided by **Let members add plugin marketplaces** and **Let members add their own plugins**. Neither is on by default. A plugin that a member adds is separate from the administrator-delivered set, so it does not show up on the **Plugins** card.